Effort can be turned down to cut latency on the Claude API when thinking accounts for most of the output. It doesn't have to be one value for everything: it can be lowered per message where turns differ, and subagents running side by side can each have their own model and effort. A lower setting is a direct trade of capability for time. Check its effect on the typical wait and also on the slow tail, the slowest tasks.